Passing `tool_choice` with type `tool` and a `name` makes Claude call that exact tool. In the Anthropic Python SDK on Claude Opus 5, which accepts forced tool use:

```python
client = anthropic.Anthropic()

tools = [
    {
        "name": "get_weather",
        "description": "Get the current weather in a given location",
        "input_schema": {
            "type": "object",
            "properties": {"location": {"type": "string"}},
            "required": ["location"],
        },
    }
]

response = client.messages.create(
    model="claude-opus-5",
    max_tokens=1024,
    tools=tools,
    tool_choice={"type": "tool", "name": "get_weather"},
    messages=[{"role": "user", "content": "What's the weather like in Tokyo?"}],
)
```

Claude Fable 5.2, Fable 5.1, Mythos 5.2, Mythos 5.1, Opus 5.6, Opus 5.5, Sonnet 5.6 and Sonnet 5.5 return a 400 error for this setting, and manual extended thinking errors with it.